One enormous work session, run on a developer's laptop at a mapping startup, keeps failing to load in the team's internal history browser with status 429. Smaller sessions load normally, and the on-call engineer is drafting a request for more capacity.

That request may miss the cause. In the Claude Compliance API, local sessions are those that run on users' machines, and their messages come from `GET /v1/compliance/apps/sessions/local/{session_id}/messages`. On a very large session, this endpoint might return the 429 known as "Server busy reading large transcripts." Despite the status code, it is not a rate limit and not a limit on the organization; it comes from no request budget, and only the local session messages endpoint returns it. The engineer should not read it as proof that the parent organization's shared 600 requests per minute were used up.